The income statement checks in `audit-xls`, a spreadsheet-audit skill in the earnings-reviewer plugin of Anthropic's anthropics/financial-services repository, are part of its model-scope integrity tests. There are three. The revenue build must tie to segment or product detail. Tax expense must equal pre-tax income × tax rate, allowing for deferred tax adjustments. Share count must tie to the dilution schedule of options, converts and buybacks.